**A client keeps asking which of their Square invoices are overdue. Can the Numbers Game – Square plugin help me follow up on those?**

It can show you what is outstanding. For chasing what is owed, the Numbers Game – Square plugin (NumbersGame MCP Square in the Claude marketplace) shows Square invoices by days past due. On request it also brings up customers, invoices and subscriptions. According to the plugin's listing, Numbers Game does not store Square customers, orders or payments: they are read when you ask and passed to Claude. If following up leads to a change inside Square, such as creating or cancelling an invoice, the change appears as a preview first and happens only after you confirm.